The Claude apps gateway has a built-in model list, and Claude Code 2.1.332 (November 25, 2026) changed it. Sonnet 5.5 replaced Sonnet 4.5 as the second model on that list. The change also affected the model that Claude Desktop starts on: where a policy allows no Opus 4.6, Claude Desktop starts on Sonnet 5.5.